**Q: I'm writing a mock server for user profile calls from Go. I assume editing a profile is a PUT or PATCH on its URL?**

Editing is a POST. The Anthropic Go SDK (anthropic-sdk-go) has three methods for a single user profile, all on /v1/user_profiles/{user_profile_id}. `client.UserProfiles.Get` reads it with GET, `client.UserProfiles.Update` changes it with POST, and `client.UserProfiles.Delete` removes it with DELETE. Every one takes a context, the profile ID string and a params value of its own type. `Get` and `Update` return `*anthropic.UserProfile`, while `Delete` returns `*anthropic.DeletedUserProfile`, and all three also return an error.

```go
// client is your SDK client, userProfileID is a string
// query is an anthropic.UserProfileGetParams
profile, err := client.UserProfiles.Get(ctx, userProfileID, query)

// params is an anthropic.UserProfileUpdateParams
updated, err := client.UserProfiles.Update(ctx, userProfileID, params)

// body is an anthropic.UserProfileDeleteParams
deleted, err := client.UserProfiles.Delete(ctx, userProfileID, body)
```